A tester on a set-top box project sees several different errors while the box waits for a person to approve Zoom access, and she asks which ones are real failures. The zoom-oauth skill in the partner-built Zoom plugin (anthropics/knowledge-work-plugins) lists four polling errors for Zoom's device flow, in which a browserless device asks repeatedly for a token.

Two of them mean the wait continues. `authorization_pending` says the user has not authorized yet, so the app keeps polling at the interval. `slow_down` says polling is too fast, so the interval grows by 5 seconds.

The other two end the attempt. `expired_token` means the device code expired after 15 minutes, and the flow restarts by requesting a new device code. `access_denied` means the user denied authorization, so the app handles the denial and does not retry.